**Failures that begin at one block and never stop**

When the fourth thinking block of a Claude Haiku 5.5 conversation fails validation along with the fifth, sixth and all the rest, it is worth checking whether the third block was left out of the request while the first two stayed. Shuffling the order of blocks, for instance by re-sorting stored content, produces the same cascade. Under preserved thinking in the Claude API, only an unbroken sequence of the original blocks is accepted, so a middle deletion or a reorder fails the block after the gap and all later blocks.